The `message_delta` event is where to look for a resumption token when a Claude Messages API streaming request has enabled Resumable Messages, a beta feature. A stream that reaches `max_tokens` or the server timeout ends with a stop reason. If `message_delta` includes the token, the stream can be resumed. The server timeout does not always finish this way: in some cases it ends in a `timeout_error` instead.